**Q: Ctrl+N doesn't start a new Claude chat in VS Code. Why not?**

The New Session shortcut in the Claude Code VS Code extension is `Ctrl+N` on Windows and Linux and `Cmd+N` on Mac. It starts a new conversation only when two conditions are both met:

1. The `enableNewConversationShortcut` setting is `true`.
2. Claude is focused.

To check the setting, press `Cmd+,` on Mac or `Ctrl+,` on Windows and Linux, then search VS Code's settings for "Claude Code". For the second condition, run the extension's Focus Input command from the editor, which moves focus to Claude's prompt box. With both in place, press the New Session shortcut again.